# Reading a `409` from a Claude Tag credential request

Most refusals of a change to a Bundle's credentials come back from the Claude Tag API (beta, for Claude Enterprise organizations) with status `400`. Three codes differ. `create_outcome_unknown` has status `503`, while `credential_already_exists` and `credential_host_in_use` have status `409`. Both `409` codes point at another credential in the same Bundle and give its ID in `error.details.credential_id`.

This Python function takes the parsed error body and describes the conflict:

```python
def describe_conflict(body):
    details = body["error"]["details"]
    code = details["error_code"]
    other = details["credential_id"]
    if code == "credential_already_exists":
        return f"{other} has the same hosts and path prefixes"
    if code == "credential_host_in_use":
        return f"{other} is read-only and covers one of the hosts"
```

**An exact match.** `credential_already_exists` means that the other credential has the same `allowed_hosts` and `path_prefixes` as the request. When the request was a resend of an add, that credential is usually the one that the first attempt stored, and the work is done. In any other situation, read it before altering it. The secret inside might be someone else's, and you can't restore it. If the refused request was an update, your own credential still has the hosts and paths that it had before.

**An overlap with a read-only credential.** `credential_host_in_use` means that a host covered by your `allowed_hosts` is also covered by a read-only credential in the Bundle. There are two ways forward: leave that host out of the request, or open claude.ai and remove the host from the read-only credential.